**The PayPal Plugin for Claude: An Overview**

The Claude plugin marketplace on claude.com lists a plugin named PayPal. It is a development plugin for Claude, intended for integrating payments, subscriptions, invoices, disputes and more by means of PayPal's APIs and PayPal's MCP server. MCP stands for Model Context Protocol.

The plugin bundles several kinds of components.

*The connector.* The plugin includes a connector called PayPal Sandbox. The address it connects to is mcp.sandbox.paypal.com.

*The skills.* Two skills are included, named paypal-best-practices and paypal-routing.

*The slash commands.* A slash command is a command whose name begins with a forward slash. The PayPal plugin provides five of them:

```
/doctor
/explain-error
/sandbox
/setup
/test-accounts
```

Two of these concern things that have gone wrong: `/doctor` looks into integration issues, and `/explain-error` deals with API errors. One, `/setup`, configures the plugin itself. The remaining two, `/sandbox` and `/test-accounts`, display information about the PayPal sandbox.

*The PreToolUse component.* The last item in the plugin's contents is named PreToolUse. Its description concerns timing: it runs before a tool call.

In total, the marketplace listing for the PayPal plugin shows nine items: the PayPal Sandbox connector, two skills, five slash commands and PreToolUse.